Staying near the planned budget and keeping members' work uninterrupted pull in different directions for a Claude Enterprise admin. Favoring the plan risks pausing people in the middle of tasks they depend on Claude for, while favoring continuity allows spend to accumulate before anyone has examined its purpose. The number that sets this balance is each group's spend limit, best picked from what the organization's usage and spend data show. The pause is not exact, since usage may slightly exceed the limit first.